A report generator summarizes exported Claude conversations for a company's legal team. For one blank turn in an otherwise complete conversation, the developer's template prints "No record of this message was ever stored."

That sentence claims more than the data supports. In the Claude Compliance API's local session transcripts (Claude Enterprise organizations, sessions on users' machines), a blank turn can carry `provenance.type` of `content_unavailable` with `provenance.reason` of `not_captured`. This reason means only that no content is available for the turn.

It does not prove that nothing was stored. Content that Anthropic's data-handling policies withhold from the Compliance API is reported with the same reason. So are individual turns that are unavailable for such reasons inside a session that was otherwise captured. A more accurate template line is "Content for this turn is not available through the Compliance API."